A platform engineer at a furniture retailer is writing a teardown runbook for the Amazon S3 bucket tied to an internal catalog-editing tool that runs on Claude. Out of habit, the first line of his draft revokes the outside party's IAM roles.

That line belongs later. The bucket is customer-owned storage for Enterprise Frontier Safeguards (EFS, in beta) on Claude Platform. When its storage destination, Anthropic's record of the bucket, is deleted, Anthropic looks inside the bucket first, so it still needs access.

The end of the runbook should read:

1. Leave Anthropic's access in place and delete the storage destination.
2. Wait until the delete has finished. In the Claude Console, the row disappears. With the Admin API, the delete request succeeds.
3. Remove Anthropic's access by removing the bucket's IAM roles with the tool that created them.
4. Delete the bucket itself, if it's no longer wanted.